**Decision guide: compaction, tool-result clearing or memory on the Claude API**

The Claude API offers three context-management primitives for long-running agents, and each addresses a different source of growth. Identify which kind of growth your agent has before picking one.

**Is the conversation itself getting long?** Choose compaction. When the conversation nears the context window limit, compaction summarizes it and restarts from that summary. The goal is a high-fidelity distillation that keeps architectural decisions, unresolved questions and key facts, drops redundant material, and lets the agent carry on with minimal loss of performance.

**Are bulky tool outputs filling the window?** Choose tool-result clearing. Every tool result joins the history and is charged against the context budget on each later turn. When the content can be fetched again, as file contents and API responses can, clearing is among the safest and lightest ways to get that space back. An agent that needs the data later repeats the call.

**Must knowledge outlive the session?** Choose the memory tool. The agent writes notes that are stored outside the context window and reads them back after a reset, whether the reset is a new session or a compaction.

The research agent in the Claude Cookbook context engineering notebook (March 20, 2026) shows all three at once:

| Symptom | Primitive |
|---|---|
| Running commentary and user follow-up questions pile up | Compaction |
| Eight documents of about 40K tokens each yield roughly 320K tokens of mostly re-readable results | Clearing |
| A Session 1 finding, such as killifish living 4-6 months, is needed in Session 2 | Memory |

The 320K figure sits well inside the range of context rot, the decline in accurate recall as the token count in the window rises.